**Where deny rules go for remote and WSL sessions in Claude Desktop**

A platform engineer named Oluwaseun rolled out rules that keep Claude away from the desktop app's extra tools. Half his team works on a shared build server over a remote login, and two Windows developers work inside their Linux subsystem. He needs to know where the rules belong for those people.

Permission deny rules for the MCP servers that Claude Desktop adds to Code tab sessions, such as `mcp__terminal` or `mcp__scheduled-tasks`, have to be in the managed settings that reach the session. The location depends on where the session runs:

- **SSH session**: add the deny rules to the managed settings that apply on the remote machine, here the build server.
- **WSL session**: extend your managed settings to WSL.

The `allowedMcpServers` and `deniedMcpServers` keys are no substitute in either case, because they can't block Desktop's own tools.